Bottoms-up adoption of Claude Code generates enthusiasm, in Anthropic's view, but it can fragment when nobody centralizes what works. Anthropic's May 14, 2026 article "How Claude Code works in large codebases" says an individual or a team needs to assemble and evangelize the right conventions. Its examples are a standardized hierarchy of CLAUDE.md context files and a curated set of skills (packaged instructions for specific task types) and plugins (bundled skills, hooks and MCP configs). Without that work, Anthropic says, knowledge will stay tribal and adoption will plateau.